**Anthropic Human Review has one state in an EFS workspace**

Anthropic Human Review cannot be combined with Enterprise Frontier Safeguards (EFS), a beta on Claude Platform. An admin who selects EFS for a workspace and saves will find that the Claude Console has turned Anthropic Human Review off for that workspace as part of the same action. From then on, any Safety Cases that Anthropic sends are your organization's to review, so choose the people on your team who will handle them.